**Q: I've got an allowlist working on my MCP toolset. Can the allowed tools also differ in whether their descriptions load up front?**

They can, because allowlisting and per-tool settings combine. The MCP connector (beta, Messages API) configures a remote Model Context Protocol server's tools in an `mcp_toolset`, where `default_config` sets defaults and `configs` overrides them by tool name. `defer_loading: true` means the tool's description isn't sent to the model initially, and it is used with the tool search tool.

```json
{
  "type": "mcp_toolset",
  "mcp_server_name": "google-calendar-mcp",
  "default_config": {
    "enabled": false,
    "defer_loading": true
  },
  "configs": {
    "search_events": {
      "enabled": true,
      "defer_loading": false
    },
    "list_events": {
      "enabled": true
    }
  }
}
```

`search_events` ends up enabled and not deferred. `list_events` is enabled and, having no `defer_loading` value of its own, inherits `true`. All remaining tools are disabled.